**`ANTHROPIC_API_KEY` in the LlamaIndex ReAct agent tutorial**

`ANTHROPIC_API_KEY` is the environment variable that carries the Claude API key in the Claude Cookbook's LlamaIndex ReAct agent tutorial (March 2024). The Python notebook assigns it through `os.environ` in its setup step, before it creates the Claude LLM object or any agent. The string shown below is a placeholder that readers replace with their own key.

```python
import os

os.environ["ANTHROPIC_API_KEY"] = "YOUR Claude API KEY"
```